**Delay in an EFS bucket move**

A bucket move in Enterprise Frontier Safeguards (EFS, beta) takes time to apply. For a while, new Sealed Safety Data can continue landing in your old Amazon S3 bucket, even after the new bucket has begun receiving objects. Keep the old bucket and Anthropic's access to it, because removing either one early can lose new data.